To follow an invitation to a Claude organization from start to finish, query the Compliance API activity feed and look for five activity types. Sending an invite produces `org_user_invite_sent`, and sending it again produces `org_user_invite_re_sent`. Acceptance appears as `org_user_invite_accepted`, rejection as `org_user_invite_rejected`, and deletion of the invite as `org_user_invite_deleted`. The `activity_types[]` query parameter narrows the feed by type, and it cannot be combined with `exclude_activity_types[]`.

```
GET /v1/compliance/activities?activity_types[]=org_user_invite_sent&activity_types[]=org_user_invite_accepted
```